Marcus, an IT lead at a furniture maker, notices that his agent runs shell commands freely but pauses before using a tool from a connected server. A third tool, which his own code executes, has no approval setting at all. He wants to know the rule.

Permission policies in Claude Managed Agents govern server-executed tools: the prebuilt agent toolset and the MCP toolset. They do not cover custom tools, which the developer gates. There are three types: `always_allow` runs a call with no confirmation, `always_ask` pauses for a `user.tool_confirmation`, and `auto` has the server evaluate each call.

The defaults explain what Marcus sees. The agent toolset defaults to `always_allow`. The MCP toolset defaults to `always_ask`, so new MCP tools cannot run unapproved. No toolset uses `auto` unless it is set.